A colleague's Python snippet and a cURL command are the only examples that a developer at a furniture-assembly service has seen of Claude Managed Agents. His own app is in Ruby, and he is tempted to rename things by intuition.

Ruby access comes from the `anthropic` gem:

```bash
gem install anthropic
```

```ruby
require "anthropic"
client = Anthropic::Client.new
```

Managed Agents calls sit under `client.beta`, for example `client.beta.agents.create`. Guessing other names is unreliable: class, method, namespace and field names in the Ruby SDK cannot be inferred from cURL request shapes or from another language's SDK. The trailing underscores in `system_:` and `send_(` are an example of Ruby-specific spelling, chosen to avoid shadowing `Kernel#system` and `Kernel#send`. For any binding he has not seen in Ruby, he checks the Ruby SDK repository or the relevant docs page.